Before every risk review, an application security engineer spends hours pasting together code excerpts, design notes and old tickets so that an AI model has enough background to help. She wonders whether other teams have moved past this chore. Uber's security team went through the same stage. Led by Chief Information Security Officer Philip Martin, it started working with Claude on threat modeling before Claude Code existed, and the team assembled the context by hand. By the time Anthropic published its interview with Martin on October 13, 2026, the arrangement had changed: with Claude Fable, Claude gathered that context itself. The material it drew from was code, design docs and ticket history.